**Q: `enable_count` is null on my skills report. Bug?**

Probably not. In the Claude API's Get Skill Usage endpoint (`GET /v1/organizations/analytics/skills`; Claude Enterprise plan, `read:analytics` scope), `enable_count` is an org-wide count of distinct accounts that enabled the skill on the requested day. It covers claude.ai only and is the skill counterpart of a plugin's `install_count`. It is null in three situations: enable reporting is not enabled for your organization; `group_by[]` or `filter[]` scopes the request to `user_id`, `rbac_group_id` or `product`, where an org-wide number would mislead; or you are in date-range rollup mode (`starting_date`/`ending_date`), since summing days would double-count members who enable the skill on more than one day. Try a single `date` without those scopes.